`AwsLambdaReceiver` is the Zoom Rivet receiver named for AWS Lambda in the `rivet-sdk` skill of the partner-built Zoom plugin for Claude. The skill lists an AWS Lambda webhook processor built with it among Rivet's high-level scenarios. Rivet itself is a Node.js framework that bundles Zoom auth handling, webhook receivers and typed API wrappers.

```text
AwsLambdaReceiver
```